A hiking planner gives Claude a weather lookup function, yet a question about San Francisco's weather comes back without a forecast. The developer expected the function to have run already.

A Claude Messages API response with `stop_reason: "tool_use"` means Claude is calling a tool that the application must run itself. Loop over `response.content`, run the tool for every block of type `tool_use` using its `name` and `input`, and return the result to Claude for the final response. In this Python code, `weather_tool` is the tool definition and `execute_tool` is the app's own function:

```python
response = client.messages.create(
    model="claude-opus-5-6",
    max_tokens=1024,
    tools=[weather_tool],
    messages=[{"role": "user", "content": "What is the weather in San Francisco?"}],
)

if response.stop_reason == "tool_use":
    for block in response.content:
        if block.type == "tool_use":
            result = execute_tool(block.name, block.input)
            # Return result to Claude for final response
```

With Resumable Messages (beta) enabled, follow that feature's steps instead.